A law firm's automation adds Claude to a new Slack channel and configures the model, instructions and environment in one call. The environment turns out to be archived, and the call fails. The developer needs to know what state the channel is in.

The Claude Tag API (beta, Claude Enterprise organizations only) treats the `settings` object as all or nothing. If it refuses any one value, it stores no setting from that request, so the valid model and instructions were not saved either. The setup itself is not undone: a channel that the request set up stays set up.

After this failed Set Up Slack Channel call, the recovery is to replace the archived `environment_id` with an active one and send the complete `settings` object through Update Slack Channel, including the values that were fine the first time.